**Q: Where do I control when PR Steward kicks in for a particular repo? I assumed the organization-wide switch decided everything.**

The organization's **Steward** switch turns PR Steward on for your Claude organization, but each repository has its own start setting. Go to **Organization settings > Claude Ship**, click **Edit** beside the repository, and open the **Steward** menu. It offers four options:

* **Off**: PR Steward doesn't start in the repository.
* **On**: it starts by itself on eligible pull requests.
* **On (including drafts)**: the same as **On**, and on draft pull requests too.
* **Manual (@claude steward)**: it starts when a person with write access asks for it with a comment or label.

Setting up PR Steward requires an Owner role or the Claude Ship Admin permission.